A controller at a construction firm, Ingrid, wants one line per employee showing their Claude cap and how much of it is used. Her developer cannot find an identifier to key those lines on.

The Claude Enterprise Admin API, in public beta for Enterprise plans with usage credits enabled, returns such lines as SpendSummary objects. A SpendSummary is a computed report row, not an addressable resource, so it has no `id`. The member appears in `scope`, whose type is `"user"`.

```json
{
  "scope": { "type": "user", "user_id": "user_01AbCdEfGh" },
  "amount": "50000",
  "currency": "USD",
  "period": "monthly",
  "source": { "type": "seat_tier", "seat_tier": "enterprise_standard" },
  "spend_limit_id": "spl_01XyZaBcDeFgHiJkLmNoPq",
  "period_to_date_spend": "31402.5"
}
```

The `amount` is the effective limit in minor units; `null` means unlimited and `"0"` means usage credits are disabled. The `period_to_date_spend` value counts usage credits accrued since the current period began, also in minor units.